**A screen-clicking test bot stops working on Amazon Bedrock**

A QA team has Claude click through a desktop point-of-sale app every night. Their bot runs Claude Sonnet 5.5 on Amazon Bedrock and declares the `computer_20251124` tool. When they swapped the model for Claude Sonnet 5.6 and left everything else alone, the nightly run ended in a 400 error.

The tool version is the cause. Claude Sonnet 5.6 supports computer use through the `computer_toolset_20260801` toolset, and it returns a 400 error for every earlier version of the computer use tool. For code coming from Claude Sonnet 5.5 or Claude Haiku 5.5, the place this matters is Amazon Bedrock, where those two models accept `computer_20251124`.

The team replaces that tool with `computer_toolset_20260801`, removes the old tool's beta header, and updates the request and agent loop, since the toolset lets Claude Sonnet 5.6 send several actions in one turn.